A bookkeeper for a DAO treasury asks Claude Code how much USDC one wallet holds and then scrolls through last week's transactions. He has the TRES Finance plugin installed and wonders why no dashboard of mismatches appeared.

The tres-recon-gaps skill in that plugin is written to trigger only when the user explicitly asks to view or close reconciliation gaps, the differences between ledger and on-chain balances. Its description rules out general balance queries, transaction history and ledger browsing, and his requests fell into those categories.

To start the skill, he has to ask for gaps directly. The description's own examples include "show me the reconciliation gaps", "close the recon gaps", "view gaps for today", "plug the reconciliation gaps for ETH" and "fix the gaps for USDC and BTC".